Priya maintains two agents for a freight company, one in TypeScript and one in Python. Both use a long block of routing rules followed by a few lines about the current shipment, and she wants the rules to stay in the prompt cache while the shipment lines change.

The TypeScript Claude Agent SDK supports this. A custom `systemPrompt` can be an array of strings, with the `SYSTEM_PROMPT_DYNAMIC_BOUNDARY` marker placed between the static part and the per-request part:

```typescript
systemPrompt: [routingRules, SYSTEM_PROMPT_DYNAMIC_BOUNDARY, shipmentDetails]
```

The marker is imported from `@anthropic-ai/claude-agent-sdk`. Her Python agent can't do the same, because the array form isn't available in the Python Agent SDK. Outside the Claude API and Claude Platform on AWS, or with pre-release capabilities off, the split needs Claude Code v2.1.334 or later, which the TypeScript SDK bundles from v0.3.334.